# Scoping a Clinical Trial Forecast

The Clinical Trial Forecast skill, published in Anthropic's anthropics/life-sciences GitHub repository, estimates the probability that a registered clinical trial meets its goal. Its prompt `forecast_scope.md` sets up a probability-of-technical-success forecast for one registered trial by having Claude write a file called project.json. A person would otherwise write this project configuration by hand. Everything that later steps need to know about the trial, the indication, the report and the model comes from what Claude puts in it.

## Inputs

The prompt names three files for Claude to read:

1. `question.md` holds the person's request, verbatim. It names the trial and may say what counts as success, which decision the forecast informs, or where to look.
2. `raw/ctgov/{{focal_nct}}.json` is the registry record of the focal trial, meaning the trial being forecast.
3. `intake/notes/background.md`, if it exists, contains background the person supplied. Claude is told to treat it as confidential unless it is plainly public, as a press release or a publication is.

## Working without the web

Web access is withheld from this step on purpose. Claude is to rely only on those files and on what a specialist already knows, and the prompt adds, "Do not narrow early." Widening the evidence is the job of later steps, which draw on the run's files and, when the person allowed them, on outside sources.

## Output

The result must be JSON that matches the project schema exactly. It has eleven top-level fields: `title`, `scope_label`, `public_thesis`, `focal_trial`, `indication`, `target`, `asset`, `report`, `simulation`, `registry` and `notes`. The `notes` field is a short paragraph explaining how Claude read the request.